**Marking up the costs Claude Code reports**

To make every cost figure in Claude Code come out higher rather than lower, an administrator applies a scaling factor greater than 1, with 10 as the maximum. Only v2.1.271 and later honor such a markup. Older versions issue a warning, disregard the factor, and still use the remainder of the configuration. The factor is the `multiplier` field in the managed `modelPricing` setting, shown here with a sample value:

```json
{"modelPricing": {"multiplier": 1.5}}
```